**Q: I added `--shutdown-drain-sec` to the Claude Code self-hosted orchestrator, yet hooks still die when systemd stops the service. I thought the flag protected them?**

The flag (Claude Code v2.1.299 or later) only makes the orchestrator wait for its running `spawn-runner` hooks, the scripts that start on-demand runners. It depends on how your supervisor delivers signals. The supervisor should send a single `SIGTERM`, to the orchestrator process alone.

Two things break that. A second `SIGTERM` cuts the drain wait short. And systemd's default `KillMode=control-group` sends `SIGTERM` to the hooks as well, so a hook can die before it submits its workload. Check how your hook starts runners before changing `KillMode`, because `KillMode=mixed` harms runners started inside the orchestrator's own unit. Self-hosted environments are in public beta on Team and Enterprise plans.